A support team lead named Tomás is tired of pasting an access token into a config file on each laptop so that the team's assistant can reach their online ticketing system. Every bug fix also means updating each machine.

His connector is a Model Context Protocol (MCP) server that needs no files, local tools, or local network. For such a server, the recommended default is to use the remote version where one exists and skip the local install entirely. A server offered over the Streamable HTTP transport runs no code on the user's machine, uses the protocol's authorization flow instead of a token in a local config file, and is patched in one place.

Risk does not disappear. The protocol threat model, covering OAuth flows, token handling, state handle hijacking, and confused deputy attacks, applies to the remote server instead of the local-machine one.